**Design note: preparing a customer-facing product for Enterprise Frontier Safeguards**

*Context.* A company has one Claude Console organization. Its engineers use Claude there for coding help, and the same organization powers a free summarization tool for outside users, who never write prompts themselves. The company wants Enterprise Frontier Safeguards (EFS), which is in beta on Claude Platform.

*Classification.* The Verification Portal (`portal.anthropic.com`) can ask, before the terms are accepted, how each organization is used and whether it processes protected health information. **Internal use** covers only cases where the company's own team uses Claude. The summarization tool is **Customer use**, because outsiders use it; being free and offering no prompt box don't change that.

*Organization layout.* An organization with both uses is marked **Customer use**. The portal can create or link a separate **Internal use** organization, and the engineers' traffic moves to it. The link between the two is permanent in either case.

*Approval.* EFS is restricted to internal use unless Anthropic approves the company to offer EFS to its customers.

*Access Transparency.* This feature records Anthropic personnel access to the data it covers. A company that offers EFS to customers falls under different Access Transparency rules, but only in the organization that carries the customers' traffic.

*Commitments the portal can ask for.*

- Respond to Anthropic's alerts within 48 hours and report back within 7 days.
- Use phishing-resistant multi-factor authentication.
- For Customer use, separate traffic with user profiles before serving customers.
- For Internal use, separate traffic with workspaces within 2 weeks.

Questions about what a requirement covers go to the Anthropic account team or support before acceptance.